**Paid Claude invoices are final**

An office manager at a veterinary clinic notices that last month's invoice for a vet's Claude Pro plan, bought on the web, shows the vet's personal name where the clinic's name was wanted. He drafts a message asking for a corrected copy.

That request cannot be fulfilled. Once an invoice for a web-purchased Claude Pro, Max, or Ultra plan is paid, the information on the finalized invoice cannot be edited. Anthropic's internal teams also cannot reissue paid invoices or modify information on previous invoices.

The details that remain editable are those on the payment method. In Settings > Billing, the vet can click "Update" next to the default payment method, enter new billing details, and check "Use a different name on invoices". Invoices that are already paid stay as they are.